The admin of a podcast-transcript search product opens the Claude Console from an airport lounge. A page appears with the title "Your current network can't access this organization". He assumed that admins were exempt from network rules.

They aren't. His organization uses IP allowlisting, a beta feature that permits access only from listed IP ranges, and anyone connecting from a disallowed address sees that page. Organization admins are blocked like everyone else, and so are owners in a Claude Enterprise organization.

To avoid lockout, an organization can optionally give them a way back in. In the Claude Console, the checkbox is **Allow admins to access this settings page from any IP address**. In claude.ai, it is **Allow owners to access this settings page from any IP address**. From an unlisted network, that route opens the allowlist settings and nothing else.